Picking a client class for Claude on Google Cloud starts with asking which service should receive the requests. When the target is the Anthropic-run Claude API, known as Claude Models on Google Cloud (Anthropic managed), Python and TypeScript code constructs the beta client `AnthropicGoogleCloud`. When the target is the Google-run service on Vertex AI (Google managed), whose endpoints, request format and features differ from those of the Anthropic-run product, the class to use is `AnthropicVertex`.